Something odd shows up in the pipeline for a legal-brief formatting tool: Terraform keeps acting as an old identity, although the job sets `ANTHROPIC_PROFILE` to the new profile. The logs hold no hint. A shared job template, written months earlier, still exports `ANTHROPIC_AUTH_TOKEN`.

That leftover variable is the cause. For the Anthropic Terraform provider on the Claude API, an exported `ANTHROPIC_API_KEY` or `ANTHROPIC_AUTH_TOKEN` takes priority over a profile, and the provider gives no warning when this happens. The exception is a provider block that sets `profile`, which ignores every other credential in the environment.

The fix is to remove the variable from the job or shell. The developer deletes the export from the template, and in a shell session can clear both names:

```bash
unset ANTHROPIC_API_KEY ANTHROPIC_AUTH_TOKEN
```